To see what a migration rulebook produces when obeyed exactly, one agent translates the test files strictly by the rules, naming the rule for each nontrivial decision and marking inline any spot the rulebook fails to cover, with no policy made up to fill it. Its work sits in a disposable worktree on a never-merged branch, isolated in context and workspace from the second translator. The Claude Code Migration Kit's `prompts/03-stress-test.md` calls this agent Translator A.